Every Monday, Ingrid, a team lead at a news publisher, reminds someone to post the weekly on-call summary. She wants recurring jobs like that to happen in the team's Slack channel, visibly, with any teammate able to switch them off.

Anthropic's On-Call Kit handles this with routines. A routine is a standing task Claude runs in the Slack channel on a schedule or trigger, such as "watch #ci-alerts" or "post the handoff Monday 9am". Ingrid creates one by pasting or saying the request in the channel. Anyone in the channel can list routines or disable them.

For visibility, the kit uses a canvas, Slack's built-in document attached to a channel. The canvas lists the channel's routines and can optionally hold the weather report, the kit's opt-in standing status report.